Revocation of a certificate authority (CA) reaches every install of a Claude Enterprise MCP tunnel that still uses that CA, and requests on those installs fail immediately. The failures last until one of two things happens: the CA is replaced, or an Owner adds it again. Adding it again is not allowed if the CA's key could be exposed, which leaves replacement as the only remedy in that case.